# How to Stream a Recipe to the Terminal with the Anthropic Go SDK

This command-line helper asks Claude Opus 5.6 for a recipe, prints the text as it arrives, and also builds the message in memory. It assumes a `client` created with `anthropic.NewClient()`.

**Step 1: Give the standing instruction.** A system prompt goes in the `System` field of `anthropic.MessageNewParams`. The field takes a slice of `anthropic.TextBlockParam`, not a plain string.

**Step 2: Open the stream** with `client.Messages.NewStreaming`.

**Step 3: Do two jobs per event.** Pass every event to `message.Accumulate`, which assembles an `anthropic.Message` from the events and returns an error. Then look for text fragments, called deltas. Reaching them takes two type switches: the event must be an `anthropic.ContentBlockDeltaEvent`, and its `Delta` must be an `anthropic.TextDelta`.

**Step 4: Check `stream.Err()`** once the loop has ended.

```go
stream := client.Messages.NewStreaming(context.TODO(), anthropic.MessageNewParams{
	Model:     anthropic.ModelClaudeOpus5_6,
	MaxTokens: 1024,
	System: []anthropic.TextBlockParam{
		{Text: "Use metric units and numbered steps."},
	},
	Messages: []anthropic.MessageParam{
		anthropic.NewUserMessage(anthropic.NewTextBlock("How do I cook lentil soup?")),
	},
})

message := anthropic.Message{}
for stream.Next() {
	event := stream.Current()
	if err := message.Accumulate(event); err != nil {
		panic(err)
	}
	switch ev := event.AsAny().(type) {
	case anthropic.ContentBlockDeltaEvent:
		switch delta := ev.Delta.AsAny().(type) {
		case anthropic.TextDelta:
			print(delta.Text)
		}
	}
}
if stream.Err() != nil {
	panic(stream.Err())
}
```

Two separate error checks appear in this program. The one inside the loop covers accumulation, and the one after it catches errors from the stream itself. `stream.Next()` drives the iteration, and `stream.Current()` hands over the event that it has reached.